**The `get_page_text` action of the browser toolset (Claude Messages API)**

`get_page_text` is a browser toolset action in the Claude Messages API that returns a page's visible text content as plain text. It prioritizes article content, and it is suited to articles, documentation and other text-heavy pages. The action's input object, `BrowserGetPageTextInput`, has a single field, `tab_id`, and that field is optional.

```
BrowserGetPageTextInput object
  tab_id: optional string or null
```